An engineering manager's team reaches Claude Code through Amazon Bedrock. Today, when developers have Claude explore and propose changes first, its shell commands are vetted automatically. She wants to know whether that will stay true next year.

It may not. From February 16, 2027, in Claude Code v2.1.348 or later, permission prompts can replace the review by the auto mode classifier (the model that checks actions in the user's place) during plan mode. The affected sessions are:

* those on a cloud provider, such as Amazon Bedrock, or on a Claude apps gateway
* those where feature-flag fetching is turned off by an environment variable set outside the repository's settings files
* VS Code extension sessions with VS Code's telemetry setting off

Her team matches the first item. Exceptions exist; for example, the change doesn't apply when someone enters plan mode directly from auto mode.